# Built-in plugins behind Claude Code's small interface features

Several of the small visual and playful parts of Claude Code became built-in plugins in version 2.1.333, dated November 30, 2026. A built-in plugin ships with Claude Code and is listed under the `/plugin` command, where these ones can be turned off.

The release converted the terminal progress bar, `/radio`, spinner tips and the busy mark in the tab title. The progress bar also started following the tab's busy status. The spinner words and turn-end words became a built-in mod, a kind of extension that hooks into Claude Code's events, and `/plugin` can turn that off as well.

These features now depend on their plugins. After 2.1.333, `/stickers`, `/radio`, the shipped spinner tips and words, example prompts and the tab title's mark all need their built-in plugins to be running. There is an exception for `spinnerTipsOverride` tips and `spinnerVerbs`, which still show. When someone runs a command whose built-in plugin is off or not running, the message names that plugin the way `/plugin` lists it, so the right entry is easy to find.

The built-in verbs mod also gained reach in this release. It was changed to run in `-p`, the SDK, Desktop and the IDE extensions too. Turning it off began to apply to conversations exported from VS Code.